# Reported, projected and envisioned: sorting ChatAndBuild's claims

Anthropic's case study of ChatAndBuild, a no-code platform for building AI applications with Claude, mixes three kinds of statement. They carry different weight and are best kept apart.

**Reported results.** The case study states that the platform served 140,000 users in 111 countries. It also states that app development time fell by 90% for users building AI-powered platforms with ChatAndBuild and Claude. No Claude model version is attached to the second figure.

**Projections.** The revenue numbers are ChatAndBuild's own estimates. Starting from 140,000 users who could sell the AI agents they create, the company estimated that this activity could generate $84M in Year 1 and grow to $500M+ by Year 3. Neither amount is presented as money already earned.

**Plans and vision.** Founder and CEO Christel Buchanan said the company was creating "cognitive derivatives," which she defined as financial instruments based on agent performance. She invited readers to imagine AI agent futures markets, or insurance products for cognitive assets; these were offered as things to picture. In the same remarks she claimed that linguistic diversity was becoming a competitive advantage, one that challenged English dominance in AI. The case study added that, as ChatAndBuild scaled to millions of NFAs (a term it uses without spelling out), the company was pushing Claude's capabilities toward persistent learning, cross-agent collaboration and complex reasoning chains.

The figure 140,000 appears in two of these groups: once as the reported user count, and once as the base for the revenue estimate.